**Supported model, rejected system message**

A developer's agent runs on a model that accepts mid-session system context, yet Claude Managed Agents (beta) turns down a request holding a lone `system.message`. Adding a `user.message` to the request doesn't help either, unless the session has async tools and the user message comes first. The explanation can be the session's state: tool events are still unresolved. Such requests keep failing until those events are resolved, for as long as the session is idle with stop reason `requires_action`.